**New here. After I click one of those action buttons in the email-agent demo, where do I see whether it worked?**

Look in the conversation itself. Actions are the one-click operations that the chat agent offers as buttons in the email-agent demo, part of Anthropic's claude-agent-sdk-demos repository. According to its Actions Specification (v2), the result of an executed action appears as a new chat message, and the UI updates accordingly. This is the last of the five lifecycle steps. Just before it, the backend runs the action's handler, returns the result to the client, and injects a result message into the chat session. The handler's result includes a `success` flag and a human-readable `message` describing the outcome.